Tomás builds internal tooling for a travel agency and is writing a validator for requests that enlarge one part of a web page. He needs to know which values must be present and which may be missing.

In the Claude Messages API, the shape he is checking is `BrowserZoomInput`, the input of the browser `zoom` action. It has two fields. The `region` field is required and is an array of exactly four numbers, ordered `[x0, y0, x1, y1]` and measured in viewport pixels, so an array of three or five numbers is invalid. The `tab_id` field is an optional string or null that names the tab to act on. When it is omitted, it defaults to the active tab.

This input therefore passes his validator and applies to the active tab:

```json
{ "region": [0, 0, 400, 300] }
```